**Q: PitchBook is about private capital, so I assume the analysis tools in PitchBook Premium for Claude only cover private market reports?**

That assumption is too narrow. The PitchBook Premium listing in the Claude marketplace names five tools ending in `_analysis`, and private market reports account for just one of them:

```
pitchbook_get_news_analysis
pitchbook_get_call_transcripts_analysis
pitchbook_get_private_market_reports_analysis
pitchbook_get_public_market_reports_analysis
pitchbook_get_help_center_analysis
```

Public market reports have a separate tool of their own. The other three are named for news, call transcripts and the help center. All five are part of the 23 tools on the listing, which PitchBook offers to its clients and powers with its MCP (Model Context Protocol) server.